Suppose a connector for an MCP tunnel in Claude Enterprise needs a scope that the MCP server's `401` response leaves out, though that response names other scopes. Claude would register only the scopes that the `401` names, falling back to `scopes_supported` in the protected-resource document only if it names none. Since **Requested scopes** in the Tunnel OAuth configuration must stay within the registered set, this case calls for your own OAuth client in place of dynamic client registration.